A developer who has finished curating agent memory with a Claude Managed Agents dream (research preview) has two options for the result: use it or throw it away. Using it means giving future sessions the new store as a `memory_store` resource, with or without the original input store. Throwing it away means archiving or deleting it. Either choice can follow an inspection in the Claude Console or with the Memory Stores API, since the result is a regular workspace memory store. It is found under the `memory_store` entry of `outputs` and is fully populated at `completed`.